Stops and signals both carry a cost, so any limit on a Claude API task has to be checked on the eval, the application's own quality test. A signal is a count the model sees, such as elapsed time, and the pressure to finish can lower quality. A stop is a hidden, enforced limit, such as a task timeout, and each time it fires an answer is lost.